**A teammate has the new command and you don't**

Oskar, a front-end developer, watches a teammate open a pull request with one Claude Code command. Back on his own laptop, the same command is absent from the `/` menu.

The command is `/ship`, and when it's missing on your own machine, updating comes first. Oskar runs this in his shell:

```bash
claude update
```

He then quits `claude` and starts it again. Had he been working in VS Code or the Desktop app, he would instead update the extension or the app and begin a new session.

After the restart, Oskar still sees no `/ship`. The next step is to quit and start `claude` one more time, because a new Claude Code feature can need a second start before it shows up.